**Q: So I've got my Zoom recordings downloading after each meeting, which honestly took me a while. What am I supposed to do with them now? Is there a recommended place to put them?**

Put them in your own system and keep track of their status. That is the fourth and last step of the recording pipeline example in the Zoom plugin, a partner-built Claude plugin in Anthropic's `knowledge-work-plugins` repository. The step reads: "Store in your system (S3/GCS/etc) and track status." S3 and GCS appear there as examples of storage, and the "etc" leaves room for others, so the example does not require one particular service. Storage follows three earlier steps: subscribing to recording webhooks, fetching the files through the recordings endpoints, and downloading them with authenticated requests.